**`extraKnownMarketplaces` and `enabledPlugins` in Claude Code**

In a team's committed `.claude/settings.json`, `extraKnownMarketplaces` registers a plugin marketplace, a source that plugins come from, on every clone of the repository. The entry takes effect after each person trusts the folder itself, not only a parent folder. `enabledPlugins` turns on a plugin from that marketplace, here `code-formatter@acme-tools`. A plugin from an external source such as a GitHub repository still needs each person to install it once.

```json
{
  "extraKnownMarketplaces": {
    "acme-tools": {
      "source": { "source": "github", "repo": "acme-corp/claude-plugins" }
    }
  },
  "enabledPlugins": { "code-formatter@acme-tools": true }
}
```